The Mac technician at an animation studio emails setup instructions for Claude Desktop to each new artist, and half of them skip steps. He wants the settings to arrive without anyone clicking anything.

Because the studio is on a Team plan (Enterprise works too), he can deploy configuration profiles, which manage Claude Desktop settings centrally without user intervention. On macOS, Claude Desktop reads its preferences from the domain `com.anthropic.claudefordesktop`. He builds a profile for that domain and uses an MDM (mobile device management) tool such as Jamf Pro, Kandji or Microsoft Intune to send it to target machines or user groups.

As an example, this entry accepts logins from two organizations, with the JSON array saved as one string:

```xml
<key>forceLoginOrgUUID</key>
<string>["<uuid-1>","<uuid-2>"]</string>
```

Claude Desktop reads that key at launch, so the app must be quit and reopened after it changes.